**`ad-creator advantage-plus` (QuickDesign CLI)**

`advantage-plus` is the batch command in the QuickDesign CLI's Smart Ad Creator group, `ad-creator`. Given a product URL, it fans out 16 ad concepts instead of the single concept that `generate` produces. The flags `--brand-kit`, `--wait` and `-o dir` are optional. When `-o <dir>` is supplied, every completed concept is saved as `<dir>/<concept>.jpg`.

```
quickdesign ad-creator advantage-plus --product-url [--brand-kit] [--wait] [-o dir]
```